No one can keep up with hundreds of papers by hand when scientific knowledge doubles every few years, according to Anthropic. Its proposed response is a pilot in which Claude pulls together findings from PubMed, bioRxiv and proprietary databases and returns structured, cited insights aimed at one specific research question. Because the output is assistive and can be reviewed in full, Anthropic considers the risk low. The pilot is listed as research synthesis and literature review in the company's Enterprise AI Transformation Guide for Life Sciences.